**Q: What kind of edit tends to pay off when iterating on a Claude app against an eval? I've mostly been swapping adjectives in the system prompt.**

Fix the failing behavior at its root. In eval hill-climbing, that means rewriting the prompt section that causes the failure, or adding the rule or capability that's missing, rather than rewording a line. The reason is measurement: an effect smaller than the eval's noise floor (its run-to-run score variation) is kept or reverted largely by chance.

"Root" doesn't mean "long", though. Effect is the measure, and diff length isn't. The whole fix might be one missing fact, a new tool, or a different `effort` setting. A two-line patch supplying the fact the failing cases lacked counts as a root fix.